# Organization-owned and member-owned Plugins compared

In the Claude API's beta Organization endpoints, a Plugin can belong to the organization or to one of its members. Some endpoints cover both kinds, and some are specific to one.

| Question | Organization-owned Plugin | Member-owned Plugin |
|---|---|---|
| What describes its audience? | Installation settings, which say which members it is for | Shares given by the Plugin's owner |
| Possible scopes | The whole organization, or one RBAC Group | Every member of the organization, an RBAC Group, or one member |
| Listing order | Most recently created first | Most recently granted first |

An RBAC Group is a group of Users in the Claude Enterprise tenant. The audience endpoints are:

```
GET    /v1/organizations/plugins/{plugin_id}/installation_settings
POST   /v1/organizations/plugins/{plugin_id}/installation_settings/{target}
DELETE /v1/organizations/plugins/{plugin_id}/installation_settings/{target}
GET    /v1/organizations/plugins/{plugin_id}/shares
```

The `POST` call sets or changes an installation setting, and the `DELETE` call removes the Plugin's own setting. The last call lists a member-owned Plugin's shares.

## Where the two kinds meet

List Plugins, `GET /v1/organizations/plugins`, returns the Plugins created under the organization with the newest first. Its results span the organization's own plugin marketplaces and members' personal plugin marketplaces.

Delete Plugin, `DELETE /v1/organizations/plugins/{plugin_id}`, also reaches both kinds, including a Plugin whose owner has since left the organization. The deletion is permanent, takes every version the Plugin holds, and matches what happens when an administrator deletes it in claude.ai. Anthropic's documentation warns against deleting a Plugin only because your pipeline did not create it, since a member or an administrator might have added it in claude.ai.